"A field guide to Claude Fable 5" (July 6, 2026) treats visual design as work its author finds difficult to articulate but recognizes on sight. In such cases the author asks Claude for several design approaches to an artifact. One example prompt reads: "I want a dashboard for this data but I have no visual taste and don't know what's possible. Make me an HTML page with 4 wildly different design directions so I can react to them." Another requests a single HTML file that mocks an editor toolbar with fake data before the real app is touched.